**Q: I assumed I had to create a second agent to tweak its instructions. What does an update call look like for Claude Managed Agents in the Anthropic Go SDK?**

You don't need a second agent. Call `client.Beta.Agents.Update` with the context, the existing agent's ID and a `BetaAgentUpdateParams` struct. The struct carries the agent's current version in `Version`, plus the fields you are changing, such as `System` for the system prompt:

```go
updatedAgent, err := client.Beta.Agents.Update(ctx, agent.ID, anthropic.BetaAgentUpdateParams{
    Version: anthropic.Int(agent.Version),
    System:  anthropic.String("You are a helpful coding agent. Always write tests."),
})
if err != nil {
    panic(err)
}
fmt.Printf("New version: %d\n", updatedAgent.Version)
```

`Version` is the number the agent has now, wrapped in `anthropic.Int`, and not the number you expect it to get. Because each agent version is immutable, an update that changes the agent is stored as a new version.